Priya has inherited her company's Terraform configuration and finds a block that looks up a cloud bucket through Anthropic's provider. She wants to know what lands in that bucket and whose account it lives in.

The block is the `anthropic_beta_external_storage` data source of the Anthropic Terraform provider, whose only official source address is `anthropics/anthropic`. It represents External Storage, a storage bucket in the organization's own cloud account. Anthropic writes inference data to that bucket from each workspace the storage is attached to. So the bucket sits in Priya's company's cloud account, and the workspaces attached to the storage are the ones whose inference data arrives there.

The provider is in public beta, and Anthropic warns that continued development may bring breaking changes that require updates to a configuration like hers.